**Review triggers and their cost**

The review trigger, set per repository in Code Review for Claude Code (Team and Enterprise plans), decides when reviews of GitHub pull requests (PRs) run and so affects total cost. "Once after PR creation" runs once per PR. "After every push" runs on each push, which multiplies the cost by the number of pushes. "Manual" incurs no cost until someone comments "@claude review" on a PR.